**`agents/tools/get_ci_status.json`: a custom tool file**

`agents/tools/get_ci_status.json` is an example of a tool file that `ant apply` (`ant` CLI 1.30.0 or later) inserts into a Claude API agent's `tools` list when the agent file references it by path or glob. It defines a custom tool with a name, a description and an input schema that requires an integer `pull_request`:

```json
{
  "type": "custom",
  "name": "get_ci_status",
  "description": "Get the CI status of a pull request",
  "input_schema": {
    "type": "object",
    "properties": {
      "pull_request": {
        "type": "integer",
        "description": "Pull request number"
      }
    },
    "required": ["pull_request"]
  }
}
```